The backend of a birdwatching field-guide app is managed from Python, and its maintainer wants one call that points a Claude workspace at the company's activated Google Cloud Storage bucket and reports the outcome.

That call is the Admin API workspace update for Enterprise Frontier Safeguards (EFS, in beta), sent as `POST /v1/organizations/workspaces/{workspace_id}` with the beta `efs-2026-10-01`. The `estrg_` ID names the External Storage, Anthropic's record of the bucket.

```python
client = anthropic.Anthropic()

workspace = client.beta.organization.workspaces.update(
    "wrkspc_01AbCdEfGhJkLmNpQrStUvWx",
    inference_data_privacy={
        "safeguards_storage": {
            "type": "external",
            "external_storage_id": "estrg_01SDCCSbTxrXDpWc1phhtcfK",
        },
        "human_review": {"type": "disabled"},
    },
    betas=["efs-2026-10-01"],
)

privacy = workspace.inference_data_privacy
if privacy and privacy.safeguards_storage:
    print(f"safeguards_storage: {privacy.safeguards_storage.type}")
```

The `if` confirms that both fields are set before reading the type. Check that the key belongs to the right organization first, since the External Storage can't be deleted after a successful attach.